**Is there a log entry for when Claude pulls a file in from one of our MCP connectors? And why does it sometimes have no chat attached?**

Yes. The Compliance API feed (`GET /v1/compliance/activities`) records a `claude_file_imported` activity when Claude downloads a file, or part of one, from a connector. `mcp_server_id` names the connector (MCP server) that the file came from, for example "mcpsrv_01Ab...". `size_bytes` is the size of the whole file in bytes, even if only part was downloaded.

The `claude_chat_id` field identifies the chat that the file was downloaded for. It is null if the download wasn't for a chat, if the chat is incognito, or if the chat couldn't be confirmed, so a null doesn't prove that no chat was involved.